**If I hand Claude our program data and ask for an impact report, do I just get back a summary paragraph and a few charts?**

No, the result is a comprehensive report. Claude first analyzes the uploaded data for the strongest evidence of impact, then writes seven parts. The Executive Summary gives busy readers the biggest achievements and key metrics. The Program Overview explains what you do and who you serve. Outcomes & Impact shows participant results in tables and charts. Participant Demographics breaks down who was reached. Narrative Elements adds stories and quotes that put the numbers in human terms. The Financial Overview summarizes revenue sources and how funds were used, and Forward-Looking Goals sets out next year's objectives based on this year's learnings.